**Q: Our finance lead asked why the big model shouldn't read every source itself in our Claude Managed Agents research pipeline. What do I tell her?**

Tell her what delegated research consists of: mostly searching, reading and extracting. That work consumes many input tokens and calls for little hard reasoning, so running it on a large model such as Claude Opus 5.6 is a poor use of that model.

Claude Managed Agents (beta) lets a coordinator agent delegate to a separate worker agent, and the worker's tokens are billed at its own model's rates. Put the bulk reading on a small worker, such as Claude Haiku 5.5, and keep the large model's tokens for planning the work, checking what comes back and synthesizing the result.